A project in the new projects experience might already be missing some sessions even when the latest Compliance API delete reports that it did nothing, because an earlier request for that project could have removed them. The latest call, whether `DELETE /v1/compliance/apps/projects/{project_id}` or `DELETE /v1/compliance/apps/chats/files/{claude_file_id}` on one of the project's files, simply could not run. The API signals this with a 503 of type `overloaded_error` and `error.details.error_code` set to `deletion_not_run`.